**Decision guide: does ClickUp's Claude connector list a tool for the job?**

In the Claude marketplace on claude.com, ClickUp appears under the tagline "Project management & collaboration for teams & agents," with an "Add to Claude" option. The questions below help a team compare three kinds of work with the tools, or named operations, that the connector lists.

**Does the work involve organizing lists and folders?**
Four tools manage ClickUp lists. A list is made with `clickup_create_list`, or with `clickup_create_list_in_folder` when it belongs in a folder, and then retrieved with `clickup_get_list` and changed with `clickup_update_list`. Folders have three tools of their own: `clickup_create_folder`, `clickup_get_folder` and `clickup_update_folder`.

**Does it involve adding to or discussing a task?**
For comments, `clickup_get_task_comments` reads them and `clickup_create_task_comment` writes one. When a file needs to go on a task, the tool is `clickup_attach_task_file`. Tagging a task falls to `clickup_add_tag_to_task`.

**Does it involve recording time?**
Five tools handle time tracking, and they divide by purpose:

- To start and stop tracking, there are `clickup_start_time_tracking` and `clickup_stop_time_tracking`.
- To add an entry, there is `clickup_add_time_entry`.
- To look at entries, `clickup_get_current_time_entry` gets the current one and `clickup_get_task_time_entries` gets those of a task.

If the answer to any of these questions is yes, the ClickUp connector lists a tool named for that work.